Olu's team pushes code to one git server, but their build machines are redirected to an internal mirror. A session reports that a feature branch can't be found, even though Olu can see it on the main server.

He administers a runner, the process that executes cloud sessions for Claude Code self-hosted environments, in public beta on Team and Enterprise plans. The error reads `couldn't be found in the remote repository` or `couldn't find remote ref`. His runner has no `checkout` hook (a script that would run in place of the runner's clone), so the runner fetches the branch itself. The redirect comes from `--git-host-rewrite`. When a rewrite applies to the repository, the host to check is the one it rewrites to. Olu confirms whether the mirror has the branch under the same name, pushes it there if it doesn't, and then sends the session a new message.